`{service}_mcp` is the naming format that Python MCP (Model Context Protocol) servers must follow under the Python guide of Anthropic's mcp-builder skill. Names are lowercase with underscores, as in `github_mcp`, `jira_mcp` and `stripe_mcp`. The guide adds four qualities the name should have. It should be general rather than tied to specific features, it should describe the service or API being integrated, it should be easy to infer from the task description, and it should carry no version numbers or dates.